**`apk add bash curl` before installing Claude Code on Alpine**

`apk add bash curl` installs the two packages that the Claude Code install command requires on Alpine Linux:

```bash
apk add bash curl
```

Alpine includes neither `bash` nor `curl` by default, so until they are present the install command fails with a `not found` error. The requirement for `bash` and `curl` applies to other musl-based distributions too. Claude Code itself, apart from the installer, requires `bash` or `zsh` on these systems.